# Three Settings That Shape Prompt Caching in the Claude Messages API

Prompt caching in the Claude Messages API is controlled by a field named `cache_control`. A developer sending raw HTTP requests, for example with cURL to `claude-opus-5-6`, has to settle where the field goes, how long the TTL (time to live) is, and how to confirm the result.

Placement has a manual route and an automatic one. On the manual route, the developer identifies the stable prefix, which is the leading portion of the prompt that repeats across requests, and attaches `cache_control` to its final block. A tutoring app whose requests all open with the same lengthy course notes would mark the block holding those notes. On the automatic route, `"cache_control"` is written as a top-level field of the request body, and the API applies it to the last cacheable block.

Duration is set inside the field's value. The basic form names only a type, and a `ttl` key requests one hour:

| Need | Value |
|---|---|
| Basic marker | `"cache_control": {"type": "ephemeral"}` |
| 1-hour TTL | `"cache_control": {"type": "ephemeral", "ttl": "1h"}` |

A manually marked block with the one-hour setting looks like this:

```json
{"type": "text", "text": "<course notes...>", "cache_control": {"type": "ephemeral", "ttl": "1h"}}
```

Confirmation comes from the response. With either placement route, the fields to inspect for cache hits are `usage.cache_creation_input_tokens` and `usage.cache_read_input_tokens`.